**Managed Agents outcome iterations: default and ceiling?**

*If I omit `max_iterations`, what do I get? Can I set 50?*

Omitting it gives you 3, and 50 is over the limit. On a `user.define_outcome` event in Claude Managed Agents (beta), the event that gives an agent an outcome description and a required rubric, `max_iterations` has a default of 3 and a maximum of 20. This event asks for the highest permitted value:

```json
{
  "type": "user.define_outcome",
  "description": "Build a DCF model for Costco in .xlsx",
  "rubric": { "type": "file", "file_id": "file_01..." },
  "max_iterations": 20
}
```

Set the field explicitly whenever you want a cap other than three iterations.